**I want Claude to work with an outside service from my Agent SDK app. Is that a skill, a hook, or something else?**

It's MCP. In the Claude Agent SDK, the way to give Claude structured tool access to an external service is MCP, configured through the `mcpServers` parameter.

The two features you named serve other goals. Skills are markdown files that supply reference material loaded when relevant, or reusable workflows, and they are set up with `settingSources` plus the `skills` option. Hooks run deterministic logic on tool calls, such as auditing, blocking, or transforming them. Once an MCP server is connected, a filesystem hook of type `"mcp_tool"` in `settings.json` can also call one of its tools.